Granting Claude Code to a group creates work, because someone has to configure which files, commands and network destinations it can reach. Doing that for a group that will never open the tool is wasted effort, which is the reason a Claude Enterprise rollout holds specialized surfaces back from groups that don't need them. Most members see their first benefit elsewhere, on the general-purpose surfaces. In this context, a surface means any place where members use Claude.